Before adding an `allowed_hosts` entry, enabling a web tool, or turning on `update_issue` or `execute_sentry_tool` for an error-fixing agent, a developer should weigh the change as carefully as giving that same power to a stranger. The reasons are that the agent's shell is set to `always_allow` and that the text it reads is attacker-writable. This is the first design rule in the CLAUDE.md of the Sentry autofix quickstart for Claude Managed Agents, and it covers any change that could extend the agent's reach.